Each time Amara tweaks the colors of her home-built medication-free hydration reminder, she gets asked again whether it may send notifications. She already said yes last week and suspects a bug.

The repeat prompt is by design for artifacts installed as apps in Claude Desktop, a beta feature. An "Allow" covers one version of the app. After any update, including her own edits, Claude asks again. A "Don't allow" works differently: it stays until she changes it, which she can do through File > Apps, selecting the app while it's open, and then "Permissions."

There is one gap in this check. If an app loads code from another site, that code can change without a new permission request, so the absence of a prompt doesn't show that all the code the app runs has stayed the same.